**We're porting a Claude agent loop to C# and TypeScript with the SDK's beta tool runner, and we want plain requests that carry the full history. What's the switch in each language?**

You have to opt out when you create the runner, because the beta tool runner uses a message thread by default. A message thread (beta) keeps the conversation on the server for a short time, so later requests send only the new messages. To run without one:

- C#: `ToolRunner(parameters, tools, thread: false)`
- TypeScript: `toolRunner({ ..., thread: false })`
- Python: `tool_runner(..., thread=False)`
- Go: `BetaToolRunnerParams{DisableThread: true}`

If you leave the option out, the runner's requests go through a thread.